**Four assumptions about Claude search result citations, checked**

These notes apply to `search_result` content blocks in the Claude Messages API, with `claude-sonnet-5-6` as the example of a supported model. A `search_result` block holds your text in a `content` array of text blocks so that the model can cite it.

*"My prompt has to ask for citations."* It does not. Once `"citations": {"enabled": true}` is set on the search results (the default is off), `claude-sonnet-5-6` attaches citations by itself when its answer uses that content. The behavior is identical for results written into a user message and for results returned by a tool call. One exception: a prompt that asks for only JSON may produce few citations or none.

*"The citations arrive as one list at the end."* They arrive spread across the answer. Each `text` block in the assistant's `content` that draws on a search result has a `citations` array of its own, and a connecting phrase between two such blocks may have no citations at all. One block can cite `search_result_index` 0 while another block in the same answer cites index 1.

*"A citation points at the exact phrase that was used."* The smallest thing that can be cited is a whole text block. Substrings inside a block are never cited. For narrower citations, split the `content` array into more and shorter text blocks before sending it.

*"Everything in `cited_text` supports the sentence."* The field returns the entire cited slice, used or unused. Suppose one block explains both authentication and rate limits, and the answer has a sentence about API keys that cites it. The rate-limit wording appears in `cited_text` as well, even though the sentence never mentions limits.